**Q: I'm reviewing a financial model made with Anthropic's xlsx skill. How should currency, zeros, negatives, multiples and years look?**

Unless the user asked for something else or the existing file follows its own conventions, Anthropic's xlsx skill specifies currency as `$#,##0`, with the unit named in the header, as in `Revenue ($mm)`. Zeros render as `-`, and that holds for percentages too. Negative numbers go in parentheses. The format the skill gives shows both a parenthesized negative and a dash for zero:

```
$#,##0;($#,##0);-
```

Valuation multiples use `0.0x`. Years are text, so a column reads `"2024"` and never `2,024`.